When an Office agent turn fails in Excel, Word, PowerPoint or Outlook, the trace in your custom OpenTelemetry collector records what was thrown and how far the query got. Open the turn's root span, `agent.query`. The class name of the exception is stored there as `error.name`, and the phase the query had reached when it failed is stored as `agent.query_phase`.